**What happens to a tool request nothing else has settled**

A tool request in the Claude Agent SDK can pass through every rule and the permission mode without being approved or denied. At that point Claude Code asks the application for a decision by calling its `canUseTool` callback. The exception is `dontAsk` mode, where the callback step is skipped and the request is denied; a mod the developer installed is still able to approve some of those calls.